**How to try an entry from claude-code-playground**

These steps apply to any entry in anthropics/claude-code-playground, the Anthropic DevRel team's GitHub collection of Claude Code setups, skills and demos. A mod serves as the running case. In this repository a mod is a plugin that changes what Claude Code does or draws its own UI.

1. **Find the folder.** Mods are kept in `claude-code/mods/`, and each mod has a folder to itself.
2. **Skip the root.** Every entry is self-contained, so nothing is installed or configured at the top of the repository.
3. **Read the entry's `README.md`.** All of them are based on `_template/README.md`, so the same ground is covered each time: what the entry shows, a demo, how it was built, how to run it, and its limitations. The account of how it was built names which publicly available model was used, gives the prompts, and reports what did not work.
4. **Follow the "Run it" section** of that README.
5. **Allow for breakage.** An entry goes through the pre-flight checklist in `_template/PREFLIGHT.md` before it is added, but that is not a promise about today. Entries come as-is, without support and without any guarantee that they still work. The DevRel team maintains the repository and warns that examples may break as Claude Code, the Claude API and the models change.